A consultancy's internal analytics portal polls the Compliance API on a timer to collect Claude conversations, and its developer wants them to arrive as they happen.

For a Claude Enterprise organization, Inference hooks offer a push-based alternative. Anthropic posts each governed transcript to the organization's AI security server, an HTTPS endpoint that returns a verdict before inference. For real-time archival, the server stores each transcript on arrival and always answers with this verdict:

```json
{"action": "allow"}
```

Two other uses suit the portal. Prompt telemetry measures how the organization uses Claude at the moment of use. A policy engine applies the firm's own rules before the model runs and denies requests that break them. Examples include model allowlists, project-scoped restrictions and working-hours controls.